Getting a Claude API client through a failed handshake with a P-384 host means adding a capability and leaving existing ones in place, because disabling current TLS versions or curves can break connections. The failure shows up as an error such as `wrong curve`. One addition that works is the P-384 curve itself, named `secp384r1`. The other is recommended, and the Claude API will make it mandatory in the future: TLS 1.3.